An urgent hotfix that must merge immediately is a poor fit for automated review with `/code-review`, and so are closed, draft, trivial automated or previously reviewed pull requests, although those four kinds are skipped automatically. Good candidates are pull requests that make meaningful changes, touch critical code paths, come from multiple contributors or need to comply with guidelines. This guidance on when to run the command appears in the README for Anthropic's Code Review Plugin.